**Compliance API endpoint and authentication (Claude for Government)**

The Claude for Government Compliance API is called with a GET request to the Claude for Government host followed by the fixed path `/gateway-api/v1/compliance/activities`. The key goes in the `x-api-key` header.

```http
GET https://<claude-for-government-host>/gateway-api/v1/compliance/activities?since=<start-time>&limit=500
x-api-key: <your-compliance-api-key>
```

The host is the domain name in the address of the organization admin portal. An Anthropic representative can confirm it for anyone who is unsure.